**Where a generated protocol gets its assessments, statistics and references**

A clinical study protocol needs efficacy and safety assessments, adverse event reporting, a statistical analysis plan that includes a sample size calculation, regulatory and operational considerations, and references. When Claude drafts a protocol with the clinical-trial-protocol skill from Anthropic's life-sciences repository, this material makes up Sections 8-11. The subskill that produces it is Step 4, titled "Clinical Protocol Operations and Statistics" and written in `references/04-protocol-operations.md`.